**So the Claude Academy connector works without logging in, and it can't read my chat with Claude. Have I got that right?**

Yes, on both counts. The Claude Academy connector, which lets Claude search and show material from Anthropic's learning site, needs no account and no sign-in. It does not know who you are, and it does not see your conversation. What it does receive is narrower: the search words, filters, or page path that Claude sends to it. Separately, when an item appears as an interactive card in an app that supports cards, the card requests the pages, images, and exercise code that it needs to display the item.